A Windows user who runs Claude Code on WSL1 and wants to speak prompts should move to native Windows, and the same advice covers any other WSL setup lacking the needed component. On Windows 10 or 11, a WSL2 installation from the Microsoft Store already comes with it. The component in question is WSLg, which Claude Code voice dictation needs in order to work under WSL.